**When to ask someone to pick another organization**

Asking for a different Claude organization is the right response when the one a person chose on the approval page is unable to approve the app. An app using linked billing in the Claude Platform OAuth beta recognizes this case from the redirect: the error is `access_denied`, and `error_description` reads `the request cannot be approved for this organization` rather than `the user declined the request`.